During code review at a company that makes a film-script feedback tool, a colleague flags a new C# method. It streams Claude's notes through `client.Beta.Messages`, but the helper that gathers the events was copied from an older method built on `client.Messages`.

The Claude API C# SDK has an aggregator for each path. An aggregator collects events as a stream is read, so the SDK can build the final message without the developer assembling deltas. For streams made through `client.Beta.Messages`, the aggregator is `BetaMessageContentAggregator`, and the new method should use it. The older, non-beta method on `client.Messages` keeps `MessageContentAggregator`, with `parameters` as its `MessageCreateParams` request:

```csharp
var aggregator = new MessageContentAggregator();
await foreach (RawMessageStreamEvent streamEvent in client.Messages.CreateStreaming(parameters).CollectAsync(aggregator))
{
    // handle events
}
Message message = aggregator.Message();
```

Both methods should read their stream just once, because each pass over a stream sends a new request.